**Frequently asked questions: data handling when a company already has an Anthropic organization**

These answers apply to Claude Models on Google Cloud (Anthropic managed), the Claude API run by Anthropic and reached through a Google Cloud project.

*Who processes the data?*
Anthropic is the data processor. Not all processing stays inside Google Cloud, because some supporting services, such as Anthropic's trust and safety systems, process data outside it.

*Is retention different from the Claude API?*
No. The same data retention policy applies, along with its model-specific requirements.

*Can our current organization be switched over?*
It can't. No existing Anthropic organization can be converted, even one that calls the Claude API directly. You create a new organization first, through the account setup steps, and then cut over to it.

*We have zero data retention (ZDR) today. Does it follow us?*
A ZDR arrangement on another Anthropic organization doesn't carry over. To get one for the new organization, contact your Anthropic account representative.

*Once ZDR is granted, does it cover every model?*
It might not. Covered Models, a group that includes Claude Opus 5.6, require 30-day data retention unless your organization qualifies to use them under ZDR. Your account representative can tell you whether you qualify.

*What if we don't qualify?*
Two routes remain. Workloads that need ZDR can stay on a model that has no 30-day retention requirement, or you can look at the other ways to use a Covered Model.